Outdoor wedding coordinators use a chat assistant that checks conditions at each venue. When the weather provider goes down, the developer's lookup function throws an exception, and the handler sends Claude an empty string. Nothing in that string says that the lookup failed.

The Claude Messages API has a flag for this case. The lookup is a client tool: Claude requests it with a `tool_use` block, the app's own code runs it, and the app answers with a `tool_result` block in a `user` message. When the tool throws an error during execution, the `tool_result` carries the error message as its `content`, plus `"is_error": true`:

```json
{
  "role": "user",
  "content": [
    {
      "type": "tool_result",
      "tool_use_id": "toolu_01A09q90qw90lq917835lq9",
      "content": "ConnectionError: the weather service API is not available (HTTP 500)",
      "is_error": true
    }
  ]
}
```

The `tool_use_id` value repeats the `id` of the `tool_use` block that asked for the failed lookup.